StudyFetch built its learning platform with Claude from the start. Anthropic's case study gives two reasons for the choice: Claude's natural communication style and its ability to handle large amounts of educational content. Esan Durrani, StudyFetch's CEO and co-founder, said, "We saw immediately that Claude sounded much more human than other AI models." He tied this to the company's AI tutor, Spark.E, which he said needs to sound friendly and natural.